Lazy opening of `ANTHROPIC_IDENTITY_TOKEN_FILE` determines when a bad path shows up under Workload Identity Federation (WIF). The variable points to the JWT issued by your identity provider, and the Anthropic SDK opens that file only at exchange time. A path that does not exist therefore produces a file-not-found error on the first request. Two checks cover it: confirm that the projected-token volume holding the JWT is mounted, and confirm that the variable's value matches the token's actual path.